The procedure for removing one install of a Claude Enterprise MCP tunnel (one cluster's or host's copy of the tunnel stack) has seven steps in a fixed order:

1. Find out which installs share the certificate authority (CA).
2. Move the CA if added hosts stay.
3. Test a remaining install.
4. Stop the departing install.
5. Revoke its tokens.
6. Revoke its CA if nothing else uses it.
7. Delete its credentials.